A ticketing company's backend has grown into services in six languages, each calling Claude through Google Cloud. The platform engineer moving them all to the Anthropic-run offering needs to know what to search for in every repository.

Migrating from Claude Models on Google Cloud (Google managed) to Claude Models on Google Cloud (Anthropic managed) means changing the code that imports and creates the SDK client:

| Language | Google managed | Anthropic managed |
|---|---|---|
| C# | `AnthropicVertexClient` | `AnthropicGoogleCloudClient` |
| Go | `vertex.WithGoogleAuth()` | `googlecloud.NewClient()` |
| Java | `VertexBackend` | `GoogleCloudBackend` |
| PHP | `Anthropic\Vertex\Client` | `Anthropic\GoogleCloud\Client` |
| Ruby | `Anthropic::VertexClient` | `Anthropic::GoogleCloudClient` |
| Rust | `vertex::ClientBuilder` | `google_cloud::Client` |

Each service first needs the SDK package that provides the new client. The middle column doubles as the search list, and each match gets the name from the right-hand column.